**Q: My agent has to call third-party services on behalf of different customers. Do I need to build my own secret store for Claude Managed Agents?**

No. Claude Managed Agents (beta) provides vaults and credentials, two authentication primitives built for this job. A vault groups the credentials of one end user. You register each credential for a third-party service once, then reference it by ID when you create a session.

Three chores disappear as a result. You don't operate a secret store of your own, you don't transmit tokens on every call, and you don't lose track of which end user the agent was acting for. For a product with many customers, you register each customer's credentials in a vault and reference that vault whenever you start a session for them.